After an acquisition, a ski-resort booking company has code scattered across Google Cloud: a virtual machine, a few event-triggered functions and a Kubernetes cluster. The architect wants each piece to reach the Claude API by proving its Google identity, and she needs a test for which pieces are eligible.

Workload Identity Federation (WIF) on Claude Platform fits, and the test is access to the instance metadata server. That server issues a Google-signed identity token for the service account attached to the workload. Five compute surfaces qualify:

- Compute Engine (GCE)
- Cloud Functions
- Google Kubernetes Engine (GKE) with Workload Identity
- Cloud Run
- App Engine

Her virtual machine on Compute Engine and her Cloud Functions code are covered once each has a user-managed Google service account attached. The cluster counts when it is GKE with Workload Identity enabled. Tokens from all five carry the issuer `https://accounts.google.com`.